**Q: I've managed paid search for years and I'm wary of tools touching spend. Am I right that Microsoft Ads Optimizer can assess my bid targets without costing me ad budget?**

Yes, according to the plugin's listing in the Claude marketplace. The microsoft-ads-budget-bidding skill in Microsoft Ads Optimizer, made by Automations.app, does its evaluation "without spending money." It looks at five things in Microsoft Ads: budgets, automated bidding, target CPA (cost per acquisition), target ROAS (return on ad spend) and marginal efficiency. All 11 agent skills in the plugin, this one included, are described as read-only.